`/desktop` is a Claude Code command that continues your current terminal session in the Desktop app, the standalone app for running Claude Code outside an IDE or terminal. Once the session is there, you can review diffs visually. The command works only under two conditions: a supported platform and sign-in are both required.

```
/desktop
```